At a fast-growing engineering consultancy, newcomers keep seeing unfamiliar names in threads and want to ask the Zoom chat assistant who a colleague is, then message that person right away. The onboarding coordinator asks whether a bot can do both.

The Zoom plugin's Team Chat bot use case, in Anthropic's knowledge-work-plugins repository, illustrates a user-lookup chain titled "Find User and Start DM", where DM means a direct message. The example query is `/bot who is John Doe?`. First, the zoom-team-chat skill receives the query. Next, the LLM identifies a "find_user" intent. The zoom-rest-api skill then searches users. Last, zoom-team-chat shows the user info along with a "Send DM" button. For the coordinator, the lookup and the way to start a conversation both arrive in the bot's final Team Chat response.